# Pre-rotation checklist for a self-issued MCP tunnel CA

This checklist is for teams that run MCP tunnels on Claude Platform (research preview) and issue certificates through their own PKI. Rotation without downtime is possible because a tunnel may have up to two active CA certificates, so a new CA can be registered while the current one is still active. Registration uses:

```http
POST /v1/tunnels/{tunnel_id}/certificates
```

**Before uploading the new CA, confirm that:**

- [ ] The file holds exactly one certificate in PEM encoding and is no larger than 8 kB.
- [ ] `BasicConstraints` is present, says `CA:TRUE` and is flagged critical.
- [ ] A `SubjectKeyIdentifier` extension exists.
- [ ] `keyCertSign` appears in `KeyUsage`.

The server certificate is the one that the MCP tunnel proxy presents during inner TLS. A server certificate tied to the new CA needs its own review.

**Before deploying the new server certificate, confirm that:**

- [ ] Its signer is a registered CA itself, with no intermediate in between.
- [ ] Its `AuthorityKeyIdentifier` is present and matches the `SubjectKeyIdentifier` of the new CA that signed it.
- [ ] The Subject Alternative Name lists a DNS name of the form `<route>.<tunnel-domain>`, or the wildcard `*.<tunnel-domain>`, which serves every route.
- [ ] Any `ExtendedKeyUsage` extension contains `serverAuth`; a certificate without the extension passes this item.

**For each of the two certificates, confirm that:**

- [ ] The current date falls inside its validity period.
- [ ] The key is RSA 2048-bit or larger, or ECDSA P-256 or larger.
- [ ] The signature uses SHA-256 or something stronger.